**What does the day-to-day Claude Code workflow look like for a Deepgram engineer? Lots of custom config?**

Very little config. Deepgram's whole setup runs on a CLAUDE.md file and a few slash commands. Kris Efland, the company's VP of Engineering, explained the choice: "A tight setup beats elaborate configs all day long."

The default loop, described in Anthropic's case study, has an engineer start Claude Code in plan mode, iterate until the plan is right, and then let Claude execute and verify. Claude Code connects over the Model Context Protocol (MCP) to the systems the engineers already use, including Slack, Asana, GitHub and Grafana, and it drives daily CLI work.